Claude Tag, Anthropic's product for tagging @Claude in Slack, gives Claude its own account in an organization's systems, not a borrowed login. Every credential's use is logged. Anthropic says this means the question "what did Claude do, and who asked for it?" always has an answer, and presents it under customizable identities for granular governance.